"This is a beta tunnel" is a banner that decides which files you use when replacing a compromised MCP tunnel in Claude Enterprise. If the old tunnel's banner said this, its files aren't reused. On Helm, begin with a new `values.yaml`, since chart 3 refuses the values and images of chart 2, the research preview's chart. On Docker Compose, work in a new directory, since the old token or key can still be in the old `.env`.